In a prototype for a DJ playlist tool, Claude is asked to install an audio-analysis package and then download track listings from a website. Both steps fail, and the developer suspects a typo in the package name.

The spelling is not the cause. The prototype uses the Claude API's code execution tool (`code_execution_20260120`), whose container is fully sandboxed and has no internet access. With no network, nothing can be fetched from a package index, so no packages beyond the pre-installed ones can be installed at runtime. The website download fails for the same reason.

The fix is to work with what the container already holds: Python 3.11 and libraries including numpy, scipy, pandas and scikit-learn. The developer can extract tempo and key figures in his own backend, upload them as a CSV or JSON file, and let Claude do the clustering and ordering inside the sandbox.